Rewriting the prompt three ways has not helped the developer of a bike-repair shop's quote generator. A plain HTTP call to the Claude API keeps returning status 500 with the type `api_error`.

That error means something unexpected failed inside Anthropic's own systems. Before resending, look at the response headers: if `x-should-retry` is `false`, do not retry. The Claude SDK follows this header automatically, but hand-written code has to check it:

```python
if headers.get("x-should-retry") == "false":
    retry = False
```

When the error persists, contact support and include the request ID, which the JSON error body carries in its `request_id` field, for example `req_011CSHoEeqs5C35K2UUqR7Fy`. Check the type first, though. A 500 whose type is `timeout_error` is a timeout, not an `api_error`.